Printing `NOTION_API_KEY` inside a Claude Managed Agents (beta) sandbox shows a stand-in string, yet a request carrying that string in an enabled location to an allowed host reaches Notion with the true key. The swap happens on the way out, never inside the sandbox. A client benefits from this only if it transmits the value unchanged, in a header or body location switched on through `injection_location`. The vault credential type that behaves this way is `environment_variable`, which is not yet supported with self-hosted sandboxes.